Every ten minutes, a language-school chain's activity board downloads its whole list of cloud sessions and compares it with the previous copy to spot what changed. The developer wants to ask only for sessions with new activity.

The Compliance API supports that kind of polling on the remote session list, `GET /v1/compliance/apps/sessions/remote`, through `order_by=updated_at`. This order requires a lower bound, either `updated_at.gte` or `updated_at.gt`, and the only other filter it allows is `organization_ids[]`:

```text
GET /v1/compliance/apps/sessions/remote?order_by=updated_at&updated_at.gte=<RFC 3339 timestamp>&organization_ids[]=<organization id>
```

Leaving out the bound, or adding a filter such as `user_ids[]` or `project_ids[]`, returns a 400 `invalid_request_error`:

```text
order_by=updated_at requires updated_at.gte or updated_at.gt, and allows no other filter except organization_ids[].
```

The bound on the first page must fall within the last 30 days, which a ten-minute poll satisfies. The upper bounds `updated_at.lt` and `updated_at.lte` are not available.